In a large monorepo, a research programmer loses track of which folder Claude Code's commands are running in, because Claude keeps hopping between subprojects. He wants a simple record of each move.

Claude Code's `CwdChanged` hook event gives him one. It runs when a shell command in the main conversation changes the working directory, for example when Claude executes `cd`. The event has no matcher support and fires on every occurrence, so any filtering by folder belongs in the hook's own script. Its input includes `old_cwd` and `new_cwd`:

```json
{
  "hooks": {
    "CwdChanged": [
      {
        "hooks": [
          { "type": "command", "command": "jq -c '{old_cwd, new_cwd}' >> ~/claude-cwd.log" }
        ]
      }
    ]
  }
}
```

The hook has no decision control, so it can record a directory change but can't block one.